**Linux configuration locations for Claude Desktop on 3P**

Claude Desktop on third-party (3P) reads one managed location and one local location on Linux:

```
Managed:      /etc/claude-desktop/managed-settings.json
Local (user): ~/.config/Claude-3p/configLibrary/
```

The managed location is a single file, and its values are written as JSON. The local location is a directory belonging to the user, and it is where the in-app configuration window writes saved configurations.